A beekeeper-turned-programmer is writing a hive-inspection assistant. Over a season, Claude should start a record for each colony, add observations, correct mistakes, relabel a hive after a split and discard records of colonies that were sold. She already has a storage service and wants the records kept there.

The Claude API memory tool covers this. Claude works on files in a `/memories` directory through six commands: `view`, `create`, `str_replace`, `insert`, `delete` and `rename`. Together they let it create, read, update and delete files that persist between sessions. Her list maps onto them: `create` for a new colony, `insert` and `str_replace` for edits, `rename` after a split, `delete` after a sale and `view` for reading.

Because the tool is client-side, her own implementation controls the storage, and her handler carries out each command against her service. API keys, passwords and tokens never belong in these files.